At Chioma's startup, Claude opens many small pull requests under the `claude[bot]` account. Their approval check passes, but Claude never approves them, so a person signs off on each one.

In Claude Approvals, this shows as the check title **Passed; no approval from Claude**. Before Claude can approve a pull request that `claude[bot]` opened, the repository needs a second GitHub App, the Claude Approvals GitHub App. Setup has two steps:

1. **Install**: an owner of the GitHub organization installs the app on the repository from github.com/apps/claude-approvals/installations/new.
2. **Link**: an Owner or Claude Ship admin who also owns the GitHub organization links the app to the Claude organization at claude.ai/settings/claude-approvals/github/finish.

Chioma's CTO holds both roles and does both steps. If the CTO can't link the app, the next move is to contact Anthropic support at support.claude.com.